# Destination types and their Params counterparts in the Telemetry Destinations API

The Claude API's beta Telemetry Destinations endpoints let an organization register OpenTelemetry destinations that receive spans. Trace settings and workspace coverage each have two types: one describes the destination, and one, ending in `Params`, describes what a create or update request sets.

| Topic | Type that describes the destination | Type that a create or update request sets |
|---|---|---|
| Settings for received traces | `BetaTelemetryDestinationTraces` | `BetaTelemetryDestinationTracesParams` |
| Workspaces covered | `BetaTelemetryDestinationWorkspaces` | `BetaTelemetryDestinationWorkspacesParams` |

**The trace pair.** Both types are objects. `BetaTelemetryDestinationTraces` contains a destination's settings for the traces that it receives. `BetaTelemetryDestinationTracesParams` carries those settings in a request, and the effect of leaving out a field depends on the operation. On create, the omitted field gets its default. On update, the stored value is kept.

**The workspace pair.** Both types are unions of three variants, and the variant names line up one to one. `BetaTelemetryDestinationWorkspaces` tells which of the organization's workspaces a destination covers, and `BetaTelemetryDestinationWorkspacesParams` expresses that coverage as a create or update request sets it.

| Variant of `BetaTelemetryDestinationWorkspaces` | Variant of `BetaTelemetryDestinationWorkspacesParams` |
|---|---|
| `BetaTelemetryDestinationWorkspacesAll` | `BetaTelemetryDestinationWorkspacesAllParams` |
| `BetaTelemetryDestinationWorkspacesInclude` | `BetaTelemetryDestinationWorkspacesIncludeParams` |
| `BetaTelemetryDestinationWorkspacesExclude` | `BetaTelemetryDestinationWorkspacesExcludeParams` |

The `Params` types belong to two requests: `POST /v1/organizations/telemetry_destinations`, which creates a destination, and `POST /v1/organizations/telemetry_destinations/{destination_id}`, which updates one.